**Q: If I change the effort level from my phone over Remote Control, does the Claude Code session on my computer pick it up? And does the phone show the right permission mode?**

Claude Code 2.1.234 (August 17, 2026) addressed both. Effort picks made on a phone or on claude.ai/code began applying to sessions hosted in a terminal, in Claude Code Desktop or in VS Code, and the session began publishing its effort level to connected clients.

The permission mode change covered Remote Control sessions started from Claude Code Desktop or VS Code. Those sessions began keeping phones and claude.ai/code updated as the permission mode changed. They also began reporting changes of model, but that update was listed for claude.ai/code only.